Whether a failed token exchange surfaces as an error depends on how much life the cached Claude API token has left. At expiry minus 120 seconds, the Anthropic SDK tolerates an unreachable token endpoint and keeps using the token it holds, good for roughly another 90 seconds. At expiry minus 30 seconds, it no longer considers that token safe, so failure becomes an error. In Workload Identity Federation, these two points are called the advisory refresh and the mandatory refresh.